`mid-conversation-output-config-2026-07-01` is the beta header required for per-message effort, the Claude Messages API feature that changes the effort level mid-conversation through a `system` message. Beta headers open up experimental features and new model capabilities before those join the standard API. In the Python SDK, the value goes in `betas`:

```python
client = anthropic.Anthropic()

response = client.beta.messages.create(
    model="claude-opus-5-6",
    max_tokens=4096,
    output_config={"effort": "high"},
    messages=[
        {"role": "user", "content": "Plan a migration from SQLite to PostgreSQL in three short steps."},
        {"role": "assistant", "content": "1. Export the SQLite data. 2. Create the PostgreSQL schema. 3. Import the data and verify row counts."},
        {"role": "system", "content": [], "output_config": {"effort": "low"}},
        {"role": "user", "content": "Summarize the plan in one sentence."},
    ],
    betas=["mid-conversation-output-config-2026-07-01"],
)
```